**We run Claude Models on Google Cloud. Can we use API tracing together with SDK tracing?**

It depends on which offering you have. OpenTelemetry API tracing for Claude is supported on Claude Models on Google Cloud (Anthropic managed), and the Google managed offering is not on its list. The full set of supported platforms has three entries: the Claude API, Claude Platform on AWS, and Claude Models on Google Cloud (Anthropic managed). The combined setup, API tracing plus SDK tracing, is supported on exactly those same three. SDK tracing, the kind you configure in code with the Anthropic SDK, has its own platform availability, so check that separately rather than inferring it from the API tracing list.